Picking a protocol version that both sides support is the next step once a Model Context Protocol (MCP) client has confirmed that its stdio server is modern, that is, built on per-request metadata and not on the legacy `initialize` handshake. In specification 2026-07-28 the client chooses from the `supportedVersions` list and then carries on. That list arrives in the `DiscoverResult` that the server returns to the `server/discover` probe.